**Catch-up runs**

A catch-up run is the single run that Claude Code Desktop starts for a local scheduled task that missed its schedule. Desktop looks for missed runs from the last seven days each time the app starts or the computer wakes. If a task missed any, exactly one catch-up run starts, for the most recently missed time, and anything older is discarded. A notification appears when the catch-up run begins.